A gym owner notices that the wage figure in her books does not match what her payroll service says is coming, and she wonders which one a forecast will use. Her payroll runs through Gusto, and the cash-flow-snapshot skill in Anthropic's Small Business plugin has a rule for this.

When Gusto is connected, the skill pulls the date of the next payroll run, its expected amount and the regular pay-schedule cadence. It describes these as the real numbers for the biggest fixed cost, used instead of inferring payroll from recurring transactions. Where Gusto and the ledger disagree on payroll, Claude is told to trust Gusto for both timing and amount and to say so in the output, so her forecast would state that Gusto's figures were used.